**Q: Simplest server-side credential for Sign in with Claude, start to finish?**

One of the two options for a confidential client in this beta is a client secret.

1. In the Claude Console, open the app's **Client authentication** tab, click **Create client secret**, and follow the prompts.
2. Copy the secret right then. The Console displays it only once.
3. Store it on your back end and keep it out of source code.
4. Send it in the request body in the `client_secret` field. It takes the place of `client_assertion_type` and `client_assertion`, the fields used by the other option, a signed JWT.

Check your OAuth client's settings too: HTTP Basic authentication isn't supported, so the secret has to travel in the body.